**Q: Zsh user. Is there a short command I can set up so one name launches Claude Code with my work account and plain `claude` stays personal?**

Add an alias to `~/.zshrc` (Bash users put the same line in `~/.bashrc`):

```bash
alias claude-work='CLAUDE_CONFIG_DIR=~/.claude-work claude'
```

The alias sets `CLAUDE_CONFIG_DIR`, the environment variable that selects Claude Code's configuration directory, so `claude-work` uses your work account while `claude` keeps your personal one. Open a new terminal and run `claude-work`. On that first run, Claude Code walks you through login and setup for the new directory. Separate directories don't keep apart two Claude Console sign-ins made without an API key, since those are stored outside the configuration directory.